**Can I send requests to my Enterprise Frontier Safeguards workspace now and switch on the Compliance API afterward?**

*I'm guessing Transcripts get backfilled. This is Claude Platform on AWS.*

Don't count on a backfill. For a workspace on Enterprise Frontier Safeguards (EFS, in beta), a request sent while the Compliance API is off might never have a Transcript, and turning the API on later doesn't guarantee one. Confirm that it's on before your first request, then leave it on.

To check, open the Compliance page in the Claude Console (https://platform.claude.com/data-controls/compliance) and look for the **Compliance API** toggle. If you're midway through EFS setup on the Data retention page, use another tab so that you stay on the setup page until you save.